**Q: What do I type to make Modern Web Guidance run a lookup on demand?**

Use the plugin's slash command:

```
/modern-web-guidance
```

With the Modern Web Guidance plugin from the Claude marketplace, this command explicitly triggers a search for guidance on a specific web feature or use case. It is one of the ways to invoke the plugin's skill directly. The skill also activates by itself when a coding agent works on web UI, layout, scroll/motion features, performance optimization, or Web APIs, and the command is there for when you want to start the search deliberately.